**Q: First migration for me, so be gentle. People keep saying "make it append-only" before moving to Claude Sonnet 5.6. What do I actually do on day one?**

Append-only means that your code adds new turns and never alters what was already sent. Claude Sonnet 5.6 needs this because, when a thinking block comes back, the API checks that the system prompt, tools and prior messages are unchanged, and returns a 400 error by default if they aren't.

Begin by searching your code for anything that edits earlier turns. Then replace each edit you find. Instructions and tools, for example, can be changed without an edit. Before investing much time, find out who manages your history: if it's a product such as the Claude Agent SDK, you might have nothing to change.